**Two engineers plan a "branch from here" button**

Mira and Tomas are building a chat tool on the Claude API with `claude-sonnet-5-6`. It is a model with preserved thinking: each thinking block is checked against the content before it, and a mismatch can return a 400 error.

**Mira:** For a branch, I'd copy the history and add the branch's goal to the top-level `system`.

**Tomas:** That edit can invalidate the copied thinking. The goal belongs in the fork's first new user message, or in a system message after it.

**Mira:** And reopening a branch next week?

**Tomas:** To the API it's an ordinary next request. We store what we sent and received, then send precisely that, with the same `system`, `tools` and earlier `messages`.

**Mira:** Users also want to drag a few good turns into another thread.

**Tomas:** The thinking can't follow them into a conversation whose history differs. We start that conversation from a summary.

**Mira:** Could I leave some thinking out of a long branch?

**Tomas:** Yes, from either end or entirely: the oldest blocks, the newest, or all of them. Never from the middle, because each block records the one it was produced after, and a gap invalidates what follows. Claude loses whatever we omit, and an omitted block can't be put back later.

**Mira:** What if the branch gets too long and I want recent turns to keep their reasoning?

**Tomas:** Then we use on-demand compaction, where the API writes the summary, and we meet its conditions for kept thinking. It returns a compaction block. That block becomes the start of `messages`, and we remove the messages it covers.